**Question: Do uploads to Claude get cleaned up automatically after a while? I assumed they vanish after a day or so and wrote no cleanup code.**

That assumption doesn't hold. A file uploaded through the Claude Files API persists until one of two things happens: you delete it, or it reaches an expiry. Expiry is optional, so a file uploaded without one stays until deletion.

With the Python SDK (0.124.0 or later), remove a file by its ID:

```python
import anthropic

client = anthropic.Anthropic()
client.files.delete("file_011CNha8iCJcU1wXNR6q4V8w")
```

Alternatively, pass `expires_in_seconds` to `client.files.upload()`, with a whole number from 3,600 to 7,776,000. That value can't be changed later, and expiry isn't a guaranteed-deletion control. Total storage is 1 TB per organization.